**What do I need set up before running the Claude Cookbook recipe "Multi-agent teams under latency pressure and budgets"?**

You need Python 3.11 or newer, the `anthropic` and `python-dotenv` packages, a Claude API key in `ANTHROPIC_API_KEY` (or in a `.env` file), and some API credit. The notebook installs the packages and creates the Python SDK's async client:

```python
%pip install -qU anthropic python-dotenv
```

```python
import anthropic
from dotenv import load_dotenv

load_dotenv()
client = anthropic.AsyncAnthropic()
```

The recipe assumes you can read async/await Python, including tasks, events and timeouts. It also assumes familiarity with the Messages API tool-use loop: a model turn, its tool calls, and the tool results you send back. The Async multi-agent orchestration cookbook covers the team mechanics it builds on.